**Official MCP Registry: does it ask for personal details? Is usage monitored?**

Possibly on both counts. To access or use the official MCP (Model Context Protocol) Registry, you may be required to give certain information, such as identification or contact details. That can happen during a registration process or in connection with using the Registry or the MCP servers in it. Whatever you provide must be accurate and current, and you agree to tell the Registry's operators promptly when it changes.

The Terms of Service also state that your use of the Registry may be monitored, for two purposes: ensuring quality and verifying that you comply with the terms.